**`rbac_groups.list` (Anthropic Python SDK, beta)**

`client.beta.organization.claude_code.managed_settings.rbac_groups.list(**params)` lists Claude Code managed settings by RBAC (role-based access control) group, using GET /v1/organizations/claude_code/managed_settings/rbac_groups. It returns `SyncPageCursor[BetaClaudeCodeRBACGroupManagedSettingsSummary]`. The items are of a summary type, which is not the same as the `BetaClaudeCodeRBACGroupManagedSettings` type that `rbac_groups.retrieve(rbac_group_id)` returns for a single group.

```python
summaries = client.beta.organization.claude_code.managed_settings.rbac_groups.list(**params)
```